A museum's audio-guide team runs three Claude features, each in its own workspace: exhibit narration, visitor questions and label translation. The director wants to know which one uses the most tokens and which one costs the most, and the app never logged either figure.

Claude Platform keeps that history already. The Usage and Cost Analytics API, which is in beta, has two endpoints:

- `GET /v1/organizations/analytics/usage` returns token and request counts.
- `GET /v1/organizations/analytics/cost` returns cost in USD.

Both break the organization's history down by dimensions such as `model`, `workspace_id`, `api_key_id`, `service_tier`, `product` and `actor`. For the museum, `group_by[]=workspace_id` on `/usage` answers the token question, and the same grouping on `/cost` answers the dollar question. The API serves both Console and Claude Enterprise organizations. In the SDKs it is reached through `.analytics.usage` and `.analytics.cost` under `client.beta.organization`.